# Questions and answers: the signed manifest behind Claude Code releases

**What does Anthropic sign?**
Every Claude Code release comes with a `manifest.json` holding the SHA256 checksum of each platform's binary. An Anthropic GPG key signs that manifest. Verifying the one signature therefore transitively verifies all the binaries the manifest lists.

**Does every release have a signature?**
No. Manifest signatures start with release `2.1.89`. Older releases still publish checksums in `manifest.json`, but no detached signature accompanies them.

**How do I get the key and know it is Anthropic's?**
Import it from its fixed URL, then print its fingerprint:

```bash
curl -fsSL https://downloads.claude.ai/keys/claude-code.asc | gpg --import
gpg --fingerprint security@anthropic.com
```

The expected fingerprint is `31DD DE24 DDFA B679 F42D 7BD2 BAA9 29FF 1A7E CACE`. These commands, like downloading the manifest and checking its signature, require a POSIX shell with `gpg` and `curl`. Windows users run them in Git Bash or WSL.

**What does success look like?**
When `gpg` verifies the manifest, it reports `Good signature from "Anthropic Claude Code Release Signing <security@anthropic.com>"`, which confirms that the cryptographic check passed.

**Why does gpg warn that the key is not certified?**
With default settings, a freshly imported key triggers `WARNING: This key is not certified with a trusted signature!`. The message is expected.

**Is a good signature enough?**
Two more conditions apply. The `Primary key fingerprint` line at the end of the output must match the fingerprint given above, and the output must contain no `BAD signature`. If either condition fails, don't use that manifest.